The MyChatBot connector for Claude, which builds and runs a business's AI sales agent from a Claude chat, requires a MyChatBot account. Having one beforehand is not necessary: connecting from Claude signs the user in and can create the account on the spot. The connector's marketplace listing also states that no API keys are involved.